Selecting TRES Finance sub-transactions by who sent or received them calls for `sender_Identifier_In: [String]` or `recipient_Identifier_In: [String]`. Bounds come in pairs: `timestamp_Gte`/`timestamp_Lte` for a date range, `amount_Gte`/`amount_Lte` for the amount, and `fiatValue_Gte`/`fiatValue_Lte` for its fiat value. A single method is matched by `tx_MethodId: String`, and a breakdown across methods comes from grouping by `tx__method_id`. These names apply to the GraphQL `subTransaction` query and are listed in tres-rollup-rules, a skill in the TRES Finance plugin for Claude Code.